A kitchenware company plans to launch a blender under a new name. Its law firm's associate is asked two things: might the name clash with an existing brand, and might someone else's patent block the product?

The IP Counsel Plugin in Anthropic's claude-for-legal repository has a command for each question:

```
/ip-legal:clearance [mark]
/ip-legal:fto-triage [product / claim scope]
```

The first takes the proposed mark and runs first-pass trademark clearance, made up of a knockout search plus confusion analysis. An attorney still signs off on the result. The second takes the product or claim scope and runs freedom-to-operate (FTO) triage, which surfaces blocking references for attorney review. Neither command settles the launch question, since one is a first pass and the other is triage. The associate runs both and brings the results to the attorney who decides.